**Q: Some of our internal services only accept traffic from approved IP addresses. Anything I should do before rolling out Claude Tag?**

File the Claude Tag network requirements request with your network team early. If any of your services restrict traffic by IP, that request belongs near the start of your preparation, because in many organizations changes to an IP allowlist (the list of addresses permitted to connect) take days to approve.

Claude Tag is Claude working in your team's Slack channels, available on Team and Enterprise plans. Setup itself connects Claude to Slack and turns Claude Tag on, and Claude gets access to other tools, such as an issue tracker or data warehouse, after that. Filing early gives the approval time to come through.